**Q: We run Claude Code through Vertex, and a response that went quiet was cut off after about five minutes. Is that intended, and can we disable it?**

It is intended. Claude Code 2.1.169 (June 8, 2026) restored a default idle timeout of 5 minutes on Vertex and Foundry, so that a stalled stream aborts instead of hanging indefinitely. To opt out, set this variable:

```
API_FORCE_IDLE_TIMEOUT=0
```

Opting out brings back the risk that the timeout exists to prevent: with no idle limit, a stream that has stalled can leave you waiting with no end. The default applies in the same way if your team reaches Claude through Foundry.